Managed Agents sessions on the Claude API keep their transcripts until the developer deletes them, because a session is a stateful resource. Those transcripts are what a dream (research preview) mines when it builds a reorganized memory store. Dreams are not eligible for zero data retention (ZDR), a status whose applicable endpoints are `/v1/agents`, `/v1/sessions` and `/v1/environments`. Self-hosted Managed Agents under Legacy ZDR are excepted from that ineligibility.